**Calls that return a single `BetaExternalKey` in Go**

An `*anthropic.BetaExternalKey` comes back from three beta calls in the Anthropic Go SDK, each on the service `client.Beta.Organization.ExternalKeys`. To add an external key, POST /v1/organizations/external_keys is sent by `New` with `anthropic.BetaOrganizationExternalKeyNewParams`. To read an existing one, GET /v1/organizations/external_keys/{external_key_id} is sent by `Get` with only the ID. To change one, POST /v1/organizations/external_keys/{external_key_id} is sent by `Update` with the ID and `anthropic.BetaOrganizationExternalKeyUpdateParams`.

```go
// newBody: anthropic.BetaOrganizationExternalKeyNewParams
key, err := client.Beta.Organization.ExternalKeys.New(ctx, newBody)

key, err = client.Beta.Organization.ExternalKeys.Get(ctx, externalKeyID)

// updateBody: anthropic.BetaOrganizationExternalKeyUpdateParams
key, err = client.Beta.Organization.ExternalKeys.Update(ctx, externalKeyID, updateBody)
```